**Do I need different beta or version values per cloud when archiving a Managed Agents session?**

*We run on the Claude API in dev and may use AWS or Google Cloud in production. I'd guess each platform has its own beta string for archiving sessions, and I'd rather not discover that at deploy time.*

The reference examples for the Archive Session endpoint (`POST /v1/sessions/{session_id}/archive`, Managed Agents beta) use identical values on all three platforms: the Claude API, Claude Platform on AWS, and Google Cloud (Anthropic managed). Each one sends:

```
anthropic-version: 2026-10-21
anthropic-beta: managed-agents-2026-04-01
```

The base URL and the authentication method do change between those examples, but these two header values stay the same, so your wrapper can share them across environments.